A search across several company tools returns overlapping results that need merging, crediting and weighing before they make a usable answer. In Anthropic's enterprise-search plugin, one skill handles that work: it removes duplicates, attributes information to its sources, rates confidence by how fresh and how authoritative each result is, and condenses large sets of results. That skill is knowledge-synthesis, whose frontmatter sets `user-invocable: false`. Its file is `enterprise-search/skills/knowledge-synthesis/SKILL.md` in the anthropics/knowledge-work-plugins repository on GitHub.